On his first day with the hookify plugin (from the GitHub repository anthropics/claude-plugins-official), a team lead opens an example rule and asks which part holds the settings and which part is the text his developers will read.

A hookify rule is a markdown file in two parts. The YAML frontmatter, the block between the `---` lines, holds the settings. The markdown body below it is the message shown when the rule matches. The example rule `warn-sensitive-files` starts like this:

```markdown
---
name: warn-sensitive-files
enabled: true
event: file
action: warn
conditions:
  - field: file_path
    operator: regex_match
    pattern: \.env$|\.env\.|credentials|secrets
---

🔐 **Sensitive file detected**
```

Its frontmatter sets five fields: `name: warn-sensitive-files`, `enabled: true`, `event: file`, `action: warn` and a `conditions` list. To change what his developers read, he edits the body, which continues with four lines of advice about handling secrets.